A study-notes app for history students is moving its Claude calls into the company's Google Cloud account. Before committing, the developer lists what the app relies on: reusing a long textbook prompt, pointing to quoted passages, returning predictably shaped data and reasoning through hard questions.

Claude Models on Google Cloud (Google managed) covers that list with prompt caching, citations, structured outputs and thinking, alongside the Messages API itself and tool use. Two more supported features carry conditions: Resumable Messages is in beta, and fast mode works on supported models only.

These are not the only supported features. The Features overview lists every feature, and each feature's page shows whether this platform supports it. Some pieces are absent: the Files API, URL sources for images and documents, and the Message Batches API are not supported, so textbooks cannot be supplied by link or through the Files API.